# The `anthropic.messages.tool_runner` span

`anthropic.messages.tool_runner` is the OpenTelemetry span for the Messages tool runner, the Anthropic SDK helper that runs your tools and sends their results back to Claude. It holds one `anthropic.messages.create` client span for each request, and each client span has a Claude API server span of the same name as its child. When the model asks to use a custom tool, that request ends. The tool's run then shows up as a span such as `anthropic.custom_tool_use get_weather`, ahead of the next request.